A support engineer is looking into a complaint that captions in a company's web video tool seem to be off for one session. She wants to read the current state directly: whether captioning is on, which language the captions use, and how translation is configured.

The Zoom Video SDK for Web exposes this through `getLiveTranscriptionStatus()` on the transcription client, the object returned by `client.getLiveTranscriptionClient()`. According to the Zoom plugin for Claude, the status object includes `isLiveTranscriptionEnabled`, `captionLanguage` and `translatedSetting`:

```javascript
const status = transcriptionClient.getLiveTranscriptionStatus();

console.log('Transcription enabled:', status.isLiveTranscriptionEnabled);
console.log('Caption language:', status.captionLanguage);
console.log('Translation settings:', status.translatedSetting);
```

The call is made without `await`. The first field tells her whether transcription is enabled, the second gives the caption language, and the third holds the translation settings.